**We maintain a Claude browser driver in both Python and TypeScript. Is the screenshot return value shaped the same in each?**

Nearly, with one spelling difference. In the Anthropic SDKs' beta browser toolset, the `screenshot` member receives a `BetaBrowserScreenshotInput`, which carries `tab_id`, and returns a `BetaScreenshotResult` holding the image as base64 data. Python names the type field `media_type`, and TypeScript names it `mediaType`. In both snippets, the backend is your own wrapper around a browser automation library.

```python
def screenshot(
    self, context: BetaToolsetCallContext, input: BetaBrowserScreenshotInput
) -> BetaScreenshotResult:
    data = self.backend.png_base64(input.tab_id)
    return BetaScreenshotResult(data=data, media_type="image/png")
```

```typescript
protected override async screenshot(
  ctx: BetaToolsetCallContext,
  input: BetaBrowserScreenshotInput
): Promise<BetaScreenshotResult> {
  const data = await this.backend.pngBase64(input.tab_id);
  return { data, mediaType: "image/png" };
}
```